**Keeping an MCP token out of reach of prompt injection**

A prompt injection has nothing to read if the agent's container never holds the token. Claude Managed Agents achieves this by having Anthropic attach the token to the MCP connection outside the sandbox. It happens only when two strings are identical down to the character: `mcp_servers[].url` on the session's agent and `auth.mcp_server_url` on the credential. The Sentry triage quickstart sets each to `https://mcp.sentry.dev/mcp`. The credential type that works this way, keyed by its `mcp_server_url`, is the `mcp_oauth` vault credential.